Production requests are the final thing to switch on when a company building on Claude Platform takes on a customer who owns an Amazon S3 or Google Cloud Storage bucket. Just before them comes a test, in which trial requests pass through the customer's dedicated workspace and the customer inspects the bucket. Ahead of the test, the customer is told what to expect, and ahead of that, the workspace is created and linked to them. Workspace, briefing, test, live traffic: that is the go-live order for a customer-held bucket in Enterprise Frontier Safeguards.